**Help-desk thread: "CloudTrail shows no Anthropic access events"**

**Ticket from Tomás:** We have Access Transparency enabled and run Claude Platform on AWS. I searched AWS CloudTrail for records of Anthropic staff viewing our prompts and found none. Is the integration broken?

**Reply from Mei:** You searched the wrong log. Claude Platform on AWS is covered, but its Access Transparency events are generated within the Compliance API. Query the Activity Feed for the `anthropic_access` activity type, which is written when Anthropic personnel view covered content. CloudTrail does not hold these events.

**Tomás:** Will our Amazon Bedrock workload appear in that feed as well?

**Mei:** No. Bedrock is partner-operated and not covered, so refer to that platform's own transparency controls.

**Tomás:** The analytics group uses Google Cloud, and another team is evaluating Microsoft Foundry.

**Mei:** Ask analytics which offering they have. Claude Models on Google Cloud (Anthropic managed) generates events in the Compliance API, and you read them with Google Cloud credentials. Claude Models on Google Cloud (Google managed) falls in the same category as Bedrock: partner-operated, not covered, with its own controls to consult. On Microsoft Foundry, Access Transparency is not available.

**Tomás:** So calling `api.anthropic.com` directly avoids all these distinctions?

**Mei:** Not entirely, because that host has its own dividing line. Claude API prompts, completions and data directly embedded in the inputs are covered. The Message Batches API and Files API are not, which mirrors zero data retention (ZDR), where those two are also excluded.

**Resolution:** No fault found. The reporter was pointed to the Compliance API Activity Feed for Claude Platform on AWS, and the Bedrock workload was marked as outside Access Transparency.